`user.interrupt` has a specific effect on a child thread that is blocked on `requires_action`, meaning it waits on pending tool calls, in a Claude Managed Agents multiagent session (beta). Each pending call is closed with an error tool result reading `"Tool execution was interrupted before completion. Please retry."` The server then re-emits `session.thread_status_idle` with `stop_reason: end_turn` directly, and the model is not sampled. Threads that belong to a dynamic workflow run are covered by separate rules.